`BetaManagedAgentsSessionResourceConfig` is a configured session resource in Managed Agents, defined in the Claude API's beta Deployments API. It takes one of three forms: a GitHub repository, a file or a memory store. The type echoes the input it was configured with, minus write-only credentials.

```text
BetaManagedAgentsSessionResourceConfig = BetaManagedAgentsGitHubRepositoryResourceConfig or BetaManagedAgentsFileResourceConfig or BetaManagedAgentsMemoryStoreResourceConfig
```